A freelancer repaired the rules-lookup assistant for a board game publisher and has a short list of tokens and one certificate to cancel. She needs to know whom at the publisher to ask and where to send that person.

The assistant uses a Claude Enterprise MCP tunnel. After a tunnel domain or ID correction, tokens and certificate authorities (CAs) are revoked by an Owner, meaning an Owner or Primary Owner. That person opens each tunnel's page from **Organization settings > Tunnels** in claude.ai (https://claude.ai/admin-settings/tunnels).

- **Correct tunnel's page:** under **Setup tokens**, revoke each setup token she got, unless it is already revoked.
- **Wrong tunnel's page, if another tunnel was involved:** revoke the tokens her install and its added hosts used there, and the CA with her install's fingerprint. Keep any token or CA that one of that tunnel's installs still uses.